When tool execution holds up a Claude API agent, the fixes are on the tool side. Store and reuse results for lookups that recur, put a timeout on calls, and, if the task permits, keep slow tools out of the chain of steps that determines finish time. For a slow custom tool, the application can also respond to the call immediately and let Claude continue during execution; that mechanism is async tools.